`thinking` and `redacted_thinking` blocks need attention when recent turns are copied verbatim into a Claude message thread restarted from a summary. On models with preserved thinking, leave both block types out of the turns you add. Those turns go after the opening `assistant` message that holds the `compaction` block, the summary written by beta threshold compaction (`compact-2026-01-12`), and the list of messages ends with a `user` message.